Two versions of a basketball scouting agent run on Claude Managed Agents with Claude Opus 5.6. Their only difference is that one is locked to run inference in the United States, and the developer wants to price both before retiring one.

The locked version has `model.inference_geo` pinned to `"us"`. That setting triggers the data residency multiplier: tokens consumed by every session running that agent are billed at 1.1x the standard rates. US-only inference on the Messages API uses the same multiplier.

Claude Opus 5.6 costs $4 per million input tokens and $20 per million output tokens. A session with 50,000 input and 15,000 output tokens costs $0.20 + $0.30 = $0.50 USD in tokens at standard rates, and $0.50 × 1.1 = $0.55 USD on the pinned agent. The setting belongs to the agent, so each of its sessions carries the multiplier.